An application that needs raw audio together with a user object has one raw audio callback for it in the Zoom Video SDK for Linux: `onOneWayAudioRawDataReceived`. The other two, `onMixedAudioRawDataReceived(AudioRawData* data_)` for mixed audio and `onSharedAudioRawDataReceived(AudioRawData* data_)` for shared audio, pass no user. `AudioRawData` is the PCM audio data handler. The Linux API reference in the Zoom plugin of anthropics/knowledge-work-plugins lists the three under "Raw Audio" in the C++ callback interface `IZoomVideoSDKDelegate`.

```cpp
virtual void onOneWayAudioRawDataReceived(AudioRawData* data_,
                                         IZoomVideoSDKUser* pUser) = 0;
```